Data retention for programmatic tool calling follows from the infrastructure beneath it. The feature, which lets Claude invoke tools from code on the Claude API with tool version `code_execution_20260120` or later, is built on code execution and uses the same sandbox containers. Container data, execution artifacts and outputs included, is kept for up to 30 days. Programmatic tool calling is not eligible for zero data retention.